**Custom tools run outside the Managed Agents sandbox**

A custom tool in Claude Managed Agents (beta) executes in your application. Your code is what limits it. The tool's permission policy is a limit as well, on one condition: your code has to act on the outcome of each call. The sandbox does not contain a custom tool, and the Managed Agents security settings do not secure it.